**We want to try a Claude Project for legal reviews, but honestly some of our standards only exist in our senior associates' heads. Which process should we start with?**

Pick the one you've documented best. Claude builds a standards guide, the reference document a review Project relies on, from the materials you provide, and a thorough playbook with up-to-date templates produces a stronger guide. Where your standards are informal tribal knowledge, consider treating this as the occasion to formalize them first, and then have Claude systematize the result. For instance, if your NDA playbook is thorough and another contract type has only unwritten habits, begin with NDAs.